Anthropic's `/validate-data` skill, in the data plugin of the knowledge-work-plugins GitHub repository, carries a catalog of common data analysis pitfalls. Its entries include join explosion, survivorship bias, incomplete period comparison, denominator shifting, average of averages, timezone mismatches and selection bias in segmentation. For each of these seven, the skill states the problem and says how to prevent it.